# Decision guide: choosing event and action for a hookify rule

Rules in hookify, a plugin from Anthropic's anthropics/claude-plugins-official repository, are markdown files matching `.claude/hookify.*.local.md`. The plugin's generic hooks read those files and check for a rule that matches the current operation. They run at four points: PreToolUse (before a tool such as Bash, Edit or Write executes), PostToolUse (after a tool executes), Stop (when Claude wants to stop working) and UserPromptSubmit (when the user submits a prompt). Writing a rule involves two choices beyond its regex pattern.

**Which event should the rule use?**

The frontmatter's `event` field accepts `bash`, `file`, `stop`, `prompt` or `all`. Example rules in the hookify help illustrate three of the five:

- To prevent a dangerous command, `block-chmod-777` uses `event: bash` and `pattern: chmod\s+777`. Its message reads: "Don't use chmod 777 - it's a security risk. Use specific permissions instead."
- To warn about debugging code, `warn-console-log` uses `event: file` and `pattern: console\.log\(`, with a reminder to remove debug logging before committing.
- To require tests before stopping, `require-tests` uses `event: stop`:

```markdown
---
name: require-tests
enabled: true
event: stop
pattern: .*
---

Did you run tests before finishing? Make sure `npm test` or equivalent was executed.
```

**Should the rule stop the operation or only comment on it?**

Choose `action: block` when execution must be prevented. Choose `action: warn` when the message should appear but the operation may proceed. Either line goes in the rule's frontmatter.